**What Reader Claude returns for each question**

Reader Claude is the doc-coauthoring skill's name for a fresh Claude conversation used to test a document without context from its writing. In the manual form of Reader Testing, which Anthropic's skill prescribes when sub-agents are unavailable, Reader Claude is instructed to provide three things for every question: the answer, whether anything was ambiguous or unclear, and what knowledge or context the document assumes is already known. Its responses are checked for correct answers and misinterpretations.